**Does it really matter whose account the EFS bucket lives in?** We run a platform on Claude and I'd treated bucket ownership in Enterprise Frontier Safeguards (EFS) as a storage detail. A colleague says it affects whether customers see our instructions.

Your colleague is right. In EFS, who holds the bucket decides whether your prompts stay private from a customer. When the customer holds it, their team can read the Transcripts (readable copies of prompts and responses) and the Safety Cases, and both show part of your prompt text. A customer who holds the bucket and also sends requests might infer text that you add, including your system prompt, even with no Safety Case. If you need to keep your prompts from a customer, hold the bucket yourself.